An engineer at a solar-panel installer runs `ant apply` to sync the files for its quoting agents and sees only one row in the plan. She wants proof that the other agents are being tracked too, and she wants to read whole field values, without altering what gets applied.

`ant apply` is the `ant` CLI command (version 1.30.0 or later) that creates and updates Claude API resources from files. Its `--verbose` flag, short form `-v`, is the one she needs. It affects the display alone, adding unchanged resources and full field values to the plan.

```bash
ant apply --dry-run -v .
```

The remaining flags do other jobs. `--dry-run` previews without applying, `--yes` skips confirmation, `--force` overrides outside changes, `--prune` removes undeclared resources, `--upgrade` re-resolves GitHub-URL skills, and `--lock-file <path>` picks a specific lockfile.